**Q: My transcript parser for the TypeScript Agent SDK looks for PDF contents in the `user` message that follows the `Read` tool result. After upgrading, that message is gone. What changed?**

Claude Code sent that separate `user` message before Agent SDK v0.3.242. From that version on, Claude receives a PDF's contents inside the `Read` call's own `tool_result` content, in one of two layouts:

- With the `pdf` output, a summary `text` block comes first, followed by a `document` block.
- With the `parts` output, the summary `text` block is followed by one block per extracted page. Each is an `image` block, or a `text` block naming the page when Claude Code couldn't render that page as an image.

Don't assume every page block is an image.